**Q: Which governance decisions do we need for Claude Science, and when?**

Settle them before scaling, not after, says Anthropic's Claude Science adoption roadmap. It lists four decisions:

1. Who owns each skill in the catalog.
2. How a skill is QC'd before it is shared beyond its author's group.
3. How provenance bundles, which let another scientist re-run an artifact, are retained for analyses that feed regulatory or publication outputs.
4. How the network allowlist is reviewed when a group requests a new external database.

The last item matters because Claude Science's network egress allowlist is deny-by-default. An agreed provenance-retention policy for regulated and publication-bound analyses also appears among the roadmap's actions for the scale phase.